A meeting scheduler lets Claude use a remote calendar server that requires users to sign in with OAuth. The developer saved a token once during setup and assumed the API would handle sign-in and renewal. Later, calendar access stopped working.

The MCP connector, a beta Messages API feature for remote Model Context Protocol (MCP) servers, accepts an access token that the application supplies. Obtaining it and keeping it fresh are the developer's jobs. The OAuth flow has to be completed before the API call, and the token refreshed as needed.

The current token goes in the `authorization_token` parameter of the server's definition:

```json
{
  "type": "url",
  "url": "https://example-server.modelcontextprotocol.io/sse",
  "name": "example-mcp",
  "authorization_token": "YOUR_TOKEN"
}
```

That object is an entry in `mcp_servers`. The scheduler should fill the field with a valid token on each request, renewing it first when required.